**Highlighting video and clearing hands in Zoom Client View**

An `action` of `'add'` or `'remove'` switches a spotlight or a pin on or off in the Zoom Meeting SDK Web Client View; the spotlight method on the `ZoomMtg` singleton is `operateSpotlight` and the pin method is `operatePin`. Permitting multi-pin is a matter of sending `allow: true` to `allowMultiPin`. For hands, putting one up is `raiseHand`, putting one down is `lowerHand`, and clearing all of them at once is `lowerAllHands`.

```javascript
// Allow multi-pin
ZoomMtg.allowMultiPin({ allow: true });

// Raise hand
ZoomMtg.raiseHand({ userId });

// Lower all hands
ZoomMtg.lowerAllHands({});
```